Programmatic tool calling on the Claude API lets the model write one script that makes all of a job's tool calls from a code execution container. The model is not sampled between those calls, and it reads only what the script prints. For example, a script can fetch every page of a year's insurance payouts and print the total, so the individual rows never need to be read by the model. It comes with a fixed overhead for starting the container and writing the script.